**Decision guide: which Ruby client class for Claude on AWS?**

The Anthropic Ruby SDK has three client classes for AWS-hosted access to Claude. The endpoint or product that the application targets determines the class, and the class determines the AWS gem to install.

| Target | Class | Required gem |
|---|---|---|
| Amazon Bedrock, `bedrock-mantle` endpoint | `Anthropic::BedrockMantleClient` | `aws-sdk-core` |
| Amazon Bedrock, `InvokeModel` API on the `bedrock-runtime` endpoint | `Anthropic::BedrockClient` | `aws-sdk-bedrockruntime` |
| Claude Platform on AWS (beta) | `Anthropic::AWSClient` | `aws-sdk-core` |

Start by asking whether the application uses Amazon Bedrock. If it does, the endpoint settles the matter: traffic for `bedrock-mantle` goes through `Anthropic::BedrockMantleClient`, while calls to `InvokeModel` on `bedrock-runtime` go through `Anthropic::BedrockClient`. The two need different gems, so moving from one to the other means checking the `Gemfile` too.

For Claude Platform on AWS, choose `Anthropic::AWSClient`. It is available in beta and comes inside the main `anthropic` gem. It takes a workspace ID, given either as the constructor's `workspace_id:` argument or through the environment variable `ANTHROPIC_AWS_WORKSPACE_ID`.

One other platform client in the Ruby SDK accepts `workspace_id:` in the same manner. `Anthropic::GoogleCloudClient`, also in beta and also shipped in the `anthropic` gem, serves Claude Models on Google Cloud (Anthropic managed). Its dependency is `googleauth`, and its variable is `ANTHROPIC_GOOGLE_CLOUD_WORKSPACE_ID`. A team that configures both clouds through the environment sets each variable for its own client.